For associated contacts on Salesforce, the cleanup checklist of `crm-autopilot` (a skill in Anthropic's small-business plugin) reads the `OpportunityContactRoles` subquery. If a person is missing from the deal, that person is created as a `Contact`, or reported as an existing unconverted `Lead`, before any role is proposed. The link to the deal is an `OpportunityContactRole`. Both the `Contact` and the role are announced to the user before they are written.